**Q: Do I have to open `/mcp` every time to see whether something needs a login? And I remember the startup count including claude.ai connectors I'd never connected. Still true?**

You don't need to open `/mcp` to find out. Claude Code shows a startup notice when one or more configured MCP (Model Context Protocol) servers need authentication.

Your memory matches older versions. Before v2.1.218, the notice also counted claude.ai connectors that weren't connected in claude.ai, which you can connect only from claude.ai settings. From v2.1.218, it counts only servers you can sign in to from Claude Code. Each server is announced once, so `/mcp` is still the place for the full list of servers that need sign-in.